The Claude Files API is not eligible for zero data retention (ZDR). A file uploaded through it stays in Anthropic's storage until one of two things happens: someone explicitly deletes it, or it reaches the expiration configured for it. Deletion is one of the API's file management operations, along with list and retrieve.